An engineering lead named Wen hears three complaints in one retrospective. Duplicated code keeps piling up, people returning from leave spend a morning catching up across four tools, and the data team repeats the same modeling chores.

Each complaint matches an idea that the Claude Code team suggests for skills, which are reusable workflows stored in `.claude/skills/<name>/SKILL.md` and shared with the team:

- A `/techdebt` command runs at the end of every session and finds duplicated code.
- A sync command pulls 7 days of Slack, GDrive, Asana and GitHub into one context dump.
- Analytics-engineer agents write dbt models, review code and test in dev.

These are ideas for Wen's team to build, so someone has to write each one and check it in. The test for further candidates is frequency: a task done more than once a day is worth turning into a skill.